**If we switch the Compliance API on today, will the Activity Feed backfill the Claude Tag changes we've already made?**

No backfill happens. The Activity Feed records a Claude Tag change only if your organization's Compliance API is on at the moment the change is made. Everything changed before you first enabled it has no event. The same goes for gaps later on: turn the Compliance API off for a week, and the Claude Tag changes from that week leave nothing in the feed. This holds for edits in claude.ai and for requests through the Claude Tag API, a beta offered to Claude Enterprise organizations only.